**Why a Claude Agent SDK agent calls tools you did not list**

An agent may edit a file even though you allowed only `Read` and `Glob`, as with these Python options:

```python
options = ClaudeAgentOptions(
    allowed_tools=["Read", "Glob"], permission_mode="acceptEdits"
)
```

That is expected in the Claude Agent SDK. The allowed tools list (`allowed_tools` in Python, `allowedTools` in TypeScript) is a pre-approval, and whether unlisted tools can be called depends on the permission mode, which in this case auto-approves file edits. When the goal is to narrow the built-in tools to a particular set, the option to pass that set to is `tools`.